Wen's team installed a Claude Code plugin called `my-plugin` that ships a code review agent. Its frontmatter names it `reviewer`. Wen wants a log entry each time exactly this agent finishes, and no entry for any agent with a similar name.

The `SubagentStop` hook runs when a subagent has finished responding, and its matcher filters on agent type. For a subagent shipped by a plugin, the agent type is the plugin-scoped identifier, here `my-plugin:reviewer`, and not the bare frontmatter name. The colon puts the matcher on the regular-expression path, so Wen anchors it with `^` and `$` to get an exact match:

```json
{
  "hooks": {
    "SubagentStop": [
      {
        "matcher": "^my-plugin:reviewer$",
        "hooks": [
          {
            "type": "command",
            "command": "/path/to/log-review.sh"
          }
        ]
      }
    ]
  }
}
```

An identical matcher works under `SubagentStart` if Wen also wants to record when the review agent begins.